RTMSManager is the recommended option of the two that the Zoom plugin for Claude's quickstart offers for building a Zoom Realtime Media Streams (RTMS) server. It ships in Zoom's official samples, so setup means cloning that repository and installing dependencies in its JavaScript boilerplate folder:

```bash
git clone https://github.com/zoom/rtms-samples.git
cd rtms-samples/boilerplate/working_js
npm install
```

The second option is the `@zoom/rtms` SDK, which is added with `npm install @zoom/rtms express`.